**Domain-specific organization and token usage**

Domain-specific organization assigns each domain covered by an Agent Skill to a file of its own, with `SKILL.md` (the main file) acting as overview and navigation. Its effect is that Claude avoids loading irrelevant context. A question about sales metrics requires only the sales-related schemas, so the finance and marketing files remain unread. The pattern applies to Skills that span multiple domains, and it delivers two benefits: low token usage and a context that stays focused on the request.